**`<system-reminder>` tags in logged requests**

`<system-reminder>` tags wrap a system reminder, the context that Claude Code adds to a conversation, when it appears inside a user message. You find these tags in the `messages` array of a logged Claude Code request, captured for example from a Claude Agent SDK session with raw request logging or a logging proxy. The tags are not the only form a reminder takes: on some models the reminder arrives as a separate message whose role is `system`, also within the `messages` array.